Describing a business and its competitive setting takes two runs of required charts in an initiating-coverage report. Numbers 05 to 09 cover the company itself, in order: overview/timeline, key milestones timeline, organizational structure, product portfolio overview and customer segmentation. Numbers 15 to 18 cover the market: market size evolution (TAM, or total addressable market), a competitive positioning matrix, a market share breakdown and competitive benchmarking. Anthropic's initiating-coverage skill, part of the financial-services repository's equity-research plugin, sets out both runs in the chart index created during Task 4 (Chart Generation).